Two buckets are needed by a platform that uses both EU multi-region and Global endpoints with Enterprise Frontier Safeguards (EFS), in beta on Claude models on Google Cloud (Google managed). One goes in `europe-west4` and the other in `us-east4`. Adding US multi-region endpoints would call for a third, in `us-west3`. These endpoint groups are what EFS calls regions, named `eu`, `global` and `us` respectively. EFS leaves batch prediction uncovered, and a platform that wants a regional endpoint has to ask its account team beforehand.